A head of data at an asset manager has a trial AI agent that works, but it sees only one source of information and was built entirely by developers. She needs to decide what to connect next and whom to add to the project.

Phase 2 of the roadmap in Anthropic's financial services guide to building autonomous AI agents, called "Expand strategically," covers both questions. On connections, it recommends adding market data feeds, CRM (customer relationship management) systems and risk databases, and it says each integration multiplies the agent's value.

On staffing, the guide recommends building an AI team that combines technologists with business experts. Its stated reason is that the best agents come from teams that deeply understand both domains. For her, that means bringing business experts in alongside the developers.